**The Advantage Solutions AI office**

Advantage Solutions stood up an AI office to govern its AI work as it adopted Claude. The office reports into a CEO-sponsored steering committee of C-suite executives, which meets regularly to review the portfolio. Chief AI Officer Bethany Miles, quoted in Anthropic's case study, said the company needed "a central force" that was thinking about where it was spending time and resources.